The Zoom for Claude connector includes tools for managing meetings in addition to its search tools. Its Claude marketplace listing names four of them: `meeting_create`, `meeting_update`, `meeting_delete`, and `in_meeting_control`. The first three share the `meeting_` prefix followed by a verb, while `in_meeting_control` follows a different naming pattern.